**Our dashboard shows 1.0 tool calls per tool-calling response for our Claude agent. Good or bad?**

If you expected parallel tool use, where Claude puts several `tool_use` blocks in one response, 1.0 says it isn't happening. The health check is the total number of `tool_use` blocks divided by the number of responses containing at least one `tool_use` block. When parallel calls are working, the value should be greater than 1.0.

As an illustration, 12 `tool_use` blocks across 8 tool-calling responses gives 1.5, while 8 across 8 gives exactly 1.0. Text-only responses stay out of the denominator. With a flat 1.0 on the Messages API, check first that all tool results for a turn are sent in one user message, then try stronger prompting.